**Process steps**

Process steps are specific steps, written into a prompt, that Claude is asked to follow. Their effect is to make Claude think through different options and considerations before it generates the final response. They are one of the two main approaches to being specific in a prompt. The other approach, quality guidelines, lists attributes of the output rather than a procedure for producing it.